Opening night at a community theater is two weeks away, and the box office's Ruby script sends the same dull reminder for every show. The stage manager wants Claude to write a livelier one.

One Messages API call through the Anthropic Ruby SDK does this. `Anthropic::Client.new` creates the client, and `client.messages.create` takes three keyword arguments: `model`, `max_tokens` (with an underscore) and `messages`, an array of hashes that each have a `role` and a `content`.

```ruby
require "anthropic"

client = Anthropic::Client.new

message = client.messages.create(
  model: Anthropic::Model::CLAUDE_OPUS_5_6,
  max_tokens: 1000,
  messages: [
    {
      role: "user",
      content: "Write a cheerful reminder email for Friday's comedy premiere."
    }
  ]
)
```

`Anthropic::Model::CLAUDE_OPUS_5_6` is Ruby's constant for the `claude-opus-5-6` model. The reply lands in `message`. The script holds no key, since the SDK picks up `ANTHROPIC_API_KEY` or an `ant auth login` sign-in automatically.